Because the eligibility mark goes away when a profile is deleted, a platform on Claude Platform first moves any customer who keeps zero data retention (ZDR) to a new profile that is approved. Such swaps aren't meant to be routine for an Enterprise Frontier Safeguards (EFS) customer whom the platform continues to serve: the profile shouldn't change, and a necessary replacement must respect the limit on changes. These rules apply to the customer's user profile.